**Listing memories as a first step in direct management**

`client.beta.memory_stores.memories.list` is part of the API that lets developers view and edit Claude Managed Agents memory stores (beta) directly. That API supports review workflows, correcting bad memories, and seeding a store before any session runs. The Python call returns a page, and every item in its `data` has a `type` and a `path`. Results arrive in a stable, server-defined order.

```python
page = client.beta.memory_stores.memories.list(
    store.id,
    path_prefix="/",
)
for item in page.data:
    print(item.type, item.path)
```